A partnerships lead asks Claude for mid-sized software companies in Germany. He has not said whether he means firms his company already tracks or firms it has never approached, and either reading makes sense.

The Prospector usage guide in the Common Room plugin, part of the anthropics/knowledge-work-plugins repository, covers this case. When a request is ambiguous and could apply to both object types, the guide tells Claude to ask: "Are you looking for net-new companies, or filtering accounts already in your workspace?" His reply settles which type to query. Net-new companies are `ProspectorCompany` records from Common Room's external data graph, and accounts in the workspace are `Organization` records. The question matters because the two types have different fields and filter sets, and the guide says never to conflate them.